# How to begin a privilege log review with the privilege-log-review skill

The privilege-log-review skill belongs to the litigation-legal plugin in Anthropic's claude-for-legal repository. A privilege log lists documents withheld from production as privileged, and the skill performs a first pass over it for attorney review. Its instructions have Claude do research, called Step 0, before touching any entry.

1. **Find the governing rules.** Research the forum's privilege-log requirements (FRCP 26(b)(5)(A) or the state equivalent), any local rule variant and the judge's standing orders.
2. **Extract what the log must contain.** Identify the required fields, the level of description and any category-log or metadata-log accommodations. Cite primary sources.
3. **Stop if coverage is thin.** When the configured legal research tool (Westlaw, CourtListener, Trellis, Descrybe or a firm platform) returns few or no results for the forum's rule, waiver doctrine or local variant, report what was found and go no further. This is the "no silent supplement" rule: Claude may not fill the gap from web search or model knowledge without asking, because accepting lower-confidence sources is a lawyer's decision.
4. **Offer four options.** The attorney can broaden the search query, try a different research tool, search the web, or leave the `[UNCERTAIN]` marker and stop. Web results are tagged `[web search — verify]` and should be checked against a primary source before anyone relies on them.
5. **Label each authority with its origin.** Citations from a legal research connector get `[Westlaw]`, `[CourtListener]`, `[Trellis]`, `[Descrybe]` or the MCP tool name. Web citations get `[web search — verify]`, citations recalled from training data get `[model knowledge — verify]`, and those supplied by the reviewing attorney get `[user provided]`.